**IAM beginner here. Could someone summarize the trust policy on the EFS transcripts and review roles, statement by statement?**

A trust policy says who may assume a role. For these two roles in the Amazon S3 Terraform for Claude Platform's Enterprise Frontier Safeguards (EFS), it has three statements:

1. `AnthropicRolesAssumeWithExternalIdAndPurpose` allows `sts:AssumeRole`.
2. `AnthropicRolesNameTheirPurpose` allows `sts:SetSourceIdentity`.
3. `OnlyNamedRolesMayRemove` denies `sts:AssumeRole` in certain cases.

Both Allow statements check `aws:PrincipalOrgID`, the role's `sts:SourceIdentity` values, the role's caller ARN pattern, and that the caller is not a role under a path. Only the first also checks `sts:ExternalId`.

The copy that shows these policies is for review only. Your customer runs only the file from the **Connect storage** dialog box.